**Q: I've done plenty of intake interviews, and my instinct is that more questions make a better record. Why does the ip-legal plugin cut so many of its setup questions for specialists?**

The cold-start-interview skill in the ip-legal plugin (Anthropic's claude-for-legal repository) instructs Claude to "Branch hard," meaning to drop interview questions that don't apply to the IP areas the user works in. Its stated reasoning is this: "A well-scoped 3-minute interview with the right fields filled in is worth more than a 15-minute interview with seven placeholders the user skipped because they don't apply." In the skill's view, asking about areas outside the user's practice produces skipped fields in the practice profile, so a specialist is asked only the questions that fit.